**`middle_click` (browser toolset, Claude beta Messages API)**

`middle_click` belongs to the `browser` toolset of the Claude beta Messages API. It performs a middle-click, and the spot can be given in either of two ways: as a viewport coordinate, or as a reference to an element on the page. The tool's input type is `BetaBrowserMiddleClickInput`. Calls appear as a `BetaBrowserMiddleClickToolUseBlock`, which includes these fields:

```
input: BetaBrowserMiddleClickInput
name: "middle_click"
toolset_name: "browser"
```